Kenji leads a mobile game team and cares about where review feedback ends up. General remarks should appear on the pull request itself, and remarks about particular code should sit next to that code. The basic auto-review example for Claude Code Action, in `docs/solutions.md` of anthropics/claude-code-action, spells out this split in its prompt to Claude:

```
Use `gh pr comment` for top-level feedback.
Use `mcp__github_inline_comment__create_inline_comment` (with `confirmed: true`) to highlight specific code issues.
Only post GitHub comments - don't submit review text as messages.
```

The first line sends overall feedback through `gh pr comment`. The second assigns specific code issues to the inline comment tool, called with `confirmed: true`. The last tells Claude to post only GitHub comments and not to submit review text as messages. Both tools also appear in the example's `--allowedTools` list under `claude_args`.